For a funnel report, the developer of a bike-shop repair estimator has to count two groups separately: shops that never finished hooking up their Claude organization, and shops that did and later dropped off. Her query lumps both under "inactive".

Claude Platform OAuth, currently a beta service, already separates them by history. The `connection_status.type` field returned by `GET /v1/user_profiles/{id}` reads `not_connected` when the user profile has never been linked to the app, and `disconnected` when it was linked and its connections have since ended.

The Claude Console uses different words for the same states: `not_connected` appears as **Not linked** and `disconnected` as **Unlinked**, statuses that only members with the Admin role see. Shops that never finished go in the `not_connected` count, and shops that dropped off go in the `disconnected` count.